**Questions and answers about ADITUS Evo's purpose and deletion tools**

*How does the ADITUS Evo connector describe itself?*
Its page in the Claude marketplace calls it "an intelligent MCP connector" that turns complex event data into actionable insights. According to that listing, speed, precision and scalability were design goals, and simple conversational interactions are the way in which users explore data, automate workflows and reach informed decisions.

*Which parts of event work can a user ask about?*
The connector covers ticketing, access control, attendee analytics, event operations and real-time business intelligence on the ADITUS Evo platform, all reachable in natural language.

*Can the ADITUS Evo connector delete records in bulk?*
Yes. Six of its listed tools are bulk-delete operations. Events are covered by `delete_events_bulk` and exhibitors by `delete_exhibitors_bulk`. For articles and their groups there are `delete_articles_bulk` and `delete_article_groups_bulk`. The last two are `delete_selections_bulk` for selections and `delete_ticket_badge_layouts_bulk` for ticket badge layouts.

*Does it handle exhibitor recommendations?*
Two listed tools deal with them, and both delete by identifier. The tool `delete_exhibitor_recommendations_by_id` removes an exhibitor recommendation. A separate tool, `delete_exhibitor_recommendation_matching_configurations_by_id`, removes a matching configuration for exhibitor recommendations. The listing therefore treats a recommendation and a matching configuration as distinct things to delete, and it shows no bulk version for either one.